**My understanding was that every Claude SDK or CLI call wants `ANTHROPIC_API_KEY` set. Why would updating an OpenTelemetry destination be any different?**

On the Claude API, managing destinations is an exception to that habit. A destination is the record that points API spans at your OTLP endpoint. When you add, change, or delete one with the SDK or the CLI, the request should carry your sign-in or token. If `ANTHROPIC_API_KEY` is set, both tools send that key instead, and the request can fail.

Clear the variable in the shell or process before you make the change:

```bash
unset ANTHROPIC_API_KEY
```

Adding and changing destinations also needs the admin role in the Claude Console organization; the developer role can view them.